Amara has one terminal where her Claude Code conversation is in plan mode. In a second terminal she launches a separate unattended task and is surprised that it doesn't start in plan mode as well.

The new task is a background session, a conversation that runs without an attached terminal. When one is dispatched from `claude agents` started in a shell, or with `claude --bg`, it starts in the permission mode that a new `claude` session in that directory would use.

There is one exception. Agent view, the research preview that `claude agents` opens, accepts dispatch defaults, which are flags applied to every session dispatched from that view. To get plan mode for her dispatched sessions, Amara opens it this way:

```bash
claude agents --permission-mode plan
```